A data analyst at a recruiting firm runs a nightly job that pulls interview meeting details from Zoom. Tonight some lookups report that nothing exists, and later ones are refused for coming too fast.

The common-errors reference in the Zoom plugin, a partner-built plugin in Anthropic's knowledge-work-plugins repository, explains both Zoom REST API statuses. `404 Not Found` means the resource doesn't exist. It is commonly caused by an invalid userId or meetingId, or by wrong use of the `me` keyword, which can take the place of a userId in paths such as `/v2/users/me`. The analyst should verify the resource ID and check the `me` keyword rules.

`429 Too Many Requests` means the rate limit was exceeded, with too many requests per second or per day. The reference calls for exponential backoff, where each retry waits longer than the last, and for throttling the requests.